Tier 1 Model Context Protocol (MCP) SDKs must mark a deprecated feature's API surface in their next release once the revision in which the feature becomes Deprecated is released as Current. They use the language's native mechanism, for example `@Deprecated` in Java, `[Obsolete]` in .NET, `@deprecated` JSDoc in TypeScript, or the `Deprecated:` doc convention in Go. Where the mechanism permits, the marking references the deprecation SEP (Specification Enhancement Proposal) and the earliest removal date.